Which C# exception goes with a given Claude API status? The C# SDK's answer, with every class in `Anthropic.Exceptions`:

| Status | Catch |
| --- | --- |
| 529 | `AnthropicOverloadedException` |
| 504 | `AnthropicGatewayTimeoutException` |
| 429 | `AnthropicRateLimitException` |
| 422 | `AnthropicUnprocessableEntityException` |
| 413 | `AnthropicContentTooLargeException` |
| 409 | `AnthropicConflictException` |
| 404 | `AnthropicNotFoundException` |
| 403 | `AnthropicForbiddenException` |
| 401 | `AnthropicUnauthorizedException` |
| 400 | `AnthropicBadRequestException` |
| Any 5xx | `Anthropic5xxException` |
| Any 4xx | `Anthropic4xxException` |

A 402 has no individual class. Identify it by checking `StatusCode` on a caught `Anthropic4xxException`.